Autodesk Product Help is a plugin that appears on the Claude marketplace at claude.com. Its stated job is to let users "Securely access Autodesk's help documentation." The plugin is built on the Autodesk Product Help MCP Server, which is the component that connects an AI agent to Autodesk's documentation. The marketplace page carries an "Add to Claude" button for installing it.